**Local files in the `view-pdf` skill**

The `view-pdf` skill, part of the PDF Viewer plugin in anthropics/knowledge-work-plugins on GitHub, lists local files among its supported sources, with one condition: their paths must be under the client's MCP roots. The plugin works through a local MCP server. A local path is passed in the `url` parameter of `display_pdf`, the tool that opens a document in the interactive viewer. The `list_pdfs` tool, which takes no arguments, reports the available local PDFs and the allowed local directories.